While drafting a plugin catalog for a design agency, an operations manager considers three labels for it: `org`, `Studio Plugins`, and `_studio.`. None of them is valid.

The catalog is a plugin marketplace for Claude Desktop on 3P (third-party), a `marketplace.json` file that lists Claude plugins, and its `name` follows fixed rules. It can have up to 128 characters, drawn from ASCII letters, digits, periods, underscores, and hyphens, which rules out the space in `Studio Plugins`. It must start with a letter or digit and can't end with a period, so `_studio.` fails on both counts. Three names are reserved: `unknown`, `org`, and `org-provisioned`. She settles on a value that meets every rule:

```json
"name": "studio-plugins"
```